`computer_20251124` is a version of the computer use tool. Claude Fable 5.2 and Claude Mythos 5.2 reject it everywhere except Amazon Bedrock. The rejection therefore applies on the first-party Claude API and on Claude Models on Google Cloud (Anthropic managed), among other platforms. Code that pairs either model with this tool version can't be moved off Amazon Bedrock without changing the version it sends.